Across the Haiku and Sonnet families, structured outputs works with six models on Claude Platform. The feature makes Claude's response follow a JSON schema sent with the request. The two supported Claude Haiku IDs are `claude-haiku-5-5` and `claude-haiku-4-5-20251001`. The four supported Claude Sonnet IDs are `claude-sonnet-4-6`, `claude-sonnet-5`, `claude-sonnet-5-5` and `claude-sonnet-5-6`.